"Why would we pay for an extra model call on every paragraph of our policy handbook?" an engineering manager asks Lena, who maintains the company's internal question-answering tool. Her searches often miss the passage that an employee needed, and she has proposed adding short descriptions.

Her proposal is summary indexing, from the Claude Cookbook guide on retrieval augmented generation (RAG) published July 2, 2024. Claude summarizes each chunk, meaning each piece of a document, and that summary is embedded along with the original text. The purpose is to capture the essence of the chunk more effectively and supply more context during both embedding and retrieval, so the embeddings become more informative. Lena should frame the benefit carefully: the guide says the approach potentially improves how well relevant documents are matched to user queries. She can measure the effect with its evaluation suite.